Keeping the speaker lineup of a Zoom event current draws on five OAuth scopes. A new speaker is created with `zoom_events:write:speaker`, edited with `zoom_events:update:speaker`, and deleted with `zoom_events:delete:speaker`. Looking up one speaker uses `zoom_events:read:speaker`, whereas listing speakers uses `zoom_events:read:list_speakers`. Each scope has an admin counterpart, for instance `zoom_events:update:speaker:admin`. These five endpoints form the Zoom Events Speakers group in the Granular OAuth Scopes reference of the partner-built Zoom plugin, published in Anthropic's knowledge-work-plugins repository.